Start on trusted sites: that is Anthropic's recommendation for people who let Claude work in its own browser. The reason is that prompt injection, meaning hidden page instructions that try to redirect Claude, can be meaningfully reduced but not eliminated by the protections in place, Anthropic says. Those protections include checks comparing Claude's actions with the user's request, and they are shared between Claude in Chrome and the built-in browser in Claude Cowork.